**Changing effort mid-conversation on cloud platforms**

Teams that reach Claude through a cloud provider can also adjust effort partway through a conversation with a system message. On the AWS side, the option exists on Amazon Bedrock, Amazon Bedrock (bedrock-runtime) and Claude Platform on AWS. On Google Cloud it covers both the Anthropic managed and the Google managed Claude Models offerings. Microsoft Foundry has it too, as does the Claude API itself. In all of these places the feature, per-message effort, is a beta, and model coverage depends on the platform.